Comparing a tool call's required arguments with the live schema and trying again is the fix that the Zoom plugin's zoom-mcp runbook, in Anthropic's knowledge-work-plugins repository, offers for one particular Zoom MCP failure. Either a required parameter was left out or the server failed while handling the call; those are the likely causes in the runbook's view. The failure shows up as `-32603 Call handle error`.